A connection that the experimental `mcpdo` client named after its URL can't be reached with the `@` syntax, because `@name` is limited to letters, digits, `_`, `.` and `-`. Names within that character set work either way, as `@my-server` or through a flag. For a URL-named Model Context Protocol (MCP) connection, the only route is `--conn <url>`, where `--conn` is shorthand for `--connection`:

```bash
mcpdo connect https://example.com/mcp
mcpdo --conn https://example.com/mcp tools/list
```